In the Corporate Counsel Plugin (`corporate-legal`) of Anthropic's claude-for-legal repository, commands and agents differ in what triggers them. A command such as the one below runs only when the user invokes it, and it is meant for the times when counsel is actively working a matter:

```
/corporate-legal:closing-checklist
```

An agent runs on a schedule instead, covering what moves while the user isn't looking. The scheduled agent listed for the plugin is dataroom-watcher.